**Comparison: two sets of flag tools in the CloudBees Unify MCP Server**

Feature flags come first among the four areas that the CloudBees Unify MCP Server covers, ahead of CI/CD, release orchestration, and security. The server is a connector on the Claude marketplace that connects AI agents to CloudBees Unify. Its listing shows ten tools that begin with `flag_`, and they split evenly into two sets of five.

| General flag tools | Custom property tools |
|---|---|
| `flag_approval_requests_list` | `flag_custom_properties_add` |
| `flag_configuration_get` | `flag_custom_properties_delete` |
| `flag_configuration_conditions_set` | `flag_custom_properties_list` |
| `flag_serve_to_target_group` | `flag_custom_properties_flag_usage_per_environment` |
| `flag_target_groups_add` | `flag_custom_properties_target_group_usage` |

The sets differ in how their names are built. In the left column, the names spread over three subjects. One tool refers to approval requests, two refer to flag configuration (one ending in `get` and one in `conditions_set`), and two refer to target groups.

In the right column, every name shares the longer prefix `flag_custom_properties_`. Three end in a plain operation: `add`, `delete`, and `list`. The other two refer to usage, one to flag usage per environment and one to target group usage.

Target groups appear on both sides of the table. They are named in `flag_serve_to_target_group` and `flag_target_groups_add` on the left and in `flag_custom_properties_target_group_usage` on the right. Among these ten tools, `flag_custom_properties_delete` is the only one with `delete` in its name.